**Can you show me with real numbers how a Claude API request with both cache TTLs gets charged?**

The API finds three positions in the prompt:

- `A`: the token count at the last cache hit, or 0 with no hits.
- `B`: the token count at the last 1-hour `cache_control` block after `A`, or equal to `A` if there is none.
- `C`: the token count at the last `cache_control` block.

You pay cache read tokens for `A`, 1-hour cache write tokens for `(B - A)`, and 5-minute cache write tokens for `(C - B)`.

Suppose a 1-hour breakpoint hits at 4,000 tokens, another 1-hour breakpoint misses at 9,000, and a final 5-minute breakpoint misses at 10,500. That is 4,000 read, 5,000 written at 1 hour, and 1,500 written at 5 minutes.